A memory, the text document kept at a path in a memory store, can contain up to 102,400 bytes (100 kB) of UTF-8 text. The Anthropic Terraform provider makes that text available through the `anthropic_beta_bedrock_memory` data source, in the read-only attribute named `content`. One condition applies: a response that uses `view=basic` leaves `content` as `null`, so the text appears with the other view value, "full".

```hcl
data "anthropic_beta_bedrock_memory" "notes" {
  memory_store_id = "memstore_..."
  memory_id       = "mem_..."
  view            = "full"
}
```